Lucía maintains her company's copy of an agent workshop and wants attendees to be able to look up shipments. None of the pre-built tools do that, and pasting shipment records into the prompt has become unwieldy.

What she needs is a new tool category in anthropics/agent-sdk-workshop, the hands-on repo for the Python Claude Agent SDK. A tool category is a group of pre-built tools that attendees pick from a list. The edit happens in `02-breakouts/_shared/tool_library.py`, in three steps:

1. Define `@tool`-decorated async functions.
2. Bundle them with `create_sdk_mcp_server`.
3. Add the result to the `TOOL_CATALOG` dict at the bottom of the file.

Step 2 looks like this:

```python
my_server = create_sdk_mcp_server(name="...", tools=[...])
```

Lucía backs her shipment tools with static JSON, as every tool in the repo is. This is maintainer work, because attendees read `@tool` code but never write it during a session.